Claude Code in the IDE is covered by an individual Pro, Max, or Ultra plan, just as Claude Code in the terminal is. Supported editors include VS Code, Cursor and other VS Code forks, and JetBrains IDEs such as IntelliJ and PyCharm. The login uses the same Claude credentials as the terminal. Work done in an IDE has no separate allowance: it counts toward the usage limits that Claude and Claude Code share.